Jin manages a ski-resort chatbot whose deploy pipeline signs in to Claude through a federation rule. When the summer-promotions workspace is no longer the pipeline's business, he destroys the Terraform resource linking the rule to it, then finds that the rule is still enabled there.

In the Anthropic Terraform provider, that link is `anthropic_federation_rule_workspace`. Running `terraform destroy` on it disables the federation rule in that workspace, and the rule itself is a separate resource, `anthropic_federation_rule`. The exception explains Jin's result: a rule with `applies_to_all_workspaces` set to `true` stays enabled in the workspace even after the destroy.

Before counting on this destroy to shut a pipeline out of one workspace, check the rule's `applies_to_all_workspaces` value. Destroying `anthropic_federation_rule` is a much bigger step, since it archives the rule permanently.